Checking balances and viewing orders on Revolut X can be done through natural language in Claude. The tools related to orders are `get_active_orders`, `get_historical_orders`, `get_order_fills` and `get_order_by_id`, while `get_balances` is the tool for balances. Together these five make up the account and order tools of the Revolut X plugin by Revolut LTD.